Dana manages the front office of a small veterinary practice, and the partners have asked her to end the clinic's paid Claude subscription for staff. She uses Claude every day as a member of the clinic's Claude Team plan, but she is neither an Owner nor the Primary Owner of the organization.

Her role settles the question. Canceling a Claude Team plan subscription belongs to two roles, Owner and Primary Owner, so Dana needs to pass the request to a colleague who holds one of them. That person navigates to Organization settings > Billing and cancels there. Once the Owner or Primary Owner has done so, the clinic won't be charged for the next billing cycle, and the staff, Dana included, keep access to Claude until the current billing cycle ends.